**Q: Replies show up all at once, no streaming. Chat SDK × Claude Managed Agents quickstart. Why?**

There are two likely causes in this quickstart, the browser research analyst in anthropics/claude-quickstarts that pairs Vercel's Chat SDK with Claude Managed Agents sessions.

The first is on the org side: session streaming isn't enabled, and the sign is that no `event_start` event ever arrives. The second is in your install: the Anthropic SDK in `node_modules` is older than 0.109.0, so it doesn't know about `event_deltas`. Check the installed version as well as your org's settings.

In either case only the token-by-token display is missing. Replies still arrive, and everything else in the quickstart keeps working.